Why would a token that is known to be good be refused? The developer of a birdwatching field-journal app sets `ANTHROPIC_AUTH_TOKEN` in her terminal, runs her script, and gets HTTP 401 `authentication_error` from the Claude API. A year earlier she had added `ANTHROPIC_API_KEY` to her shell profile, and that key has since been deleted.

When both environment variables are set, the API key wins over the token. The stale key therefore fails even though the token is valid. Some older major versions of the Anthropic SDKs send both headers. The fix is to unset the variable that is not meant to be used. She wants the token, so she removes the key from her profile and from the current session:

```bash
unset ANTHROPIC_API_KEY
```

Someone who intended to use a valid key would unset `ANTHROPIC_AUTH_TOKEN` instead.